If the Data and Privacy page is missing for an Owner who wants Claude audit logs, the reason may be the deployment type. Organizations that run Claude Desktop on a third-party provider, abbreviated 3P, and manage it from the Enterprise Admin Console don't have that page. Their steps are to open Organization settings, go to Telemetry & updates under Desktop 3P, and click "Export logs" under Compliance. Some administrator changes, such as new API keys, are absent from the resulting file.